Tomasz maintains a Claude Code setup that fans work out to dozens of sub-agents, with automated checks attached to their events. He wants to know how many checks can be in flight together, and whether the half-second time limit he gave one of them is honored.

His checks are prompt hooks and agent hooks, and Claude Code 2.1.312 (October 27, 2026) put a ceiling on them. The release limited them to at most 24 running at a time per session, and hooks from sub-agents count toward that session's total. On top of the 24, at most 12 more can run that have waited longer than their event's timeout. The same change made a `timeout` under 1 second count as 1 second, so his 0.5 value is treated as 1. He plans his fan-out around those numbers.